# Recipe: keep a record of every page a streamed request fetched

**Goal.** For a streamed Claude Messages API response that uses the web fetch tool, store each retrieved URL with the size of its content, so that token spending can be traced to specific pages.

**Method.** Run this Python function on the parsed JSON data of each stream event:

```python
fetched = {}

def record(event):
    if event["type"] != "content_block_start":
        return
    block = event["content_block"]
    if block["type"] != "web_fetch_tool_result":
        return
    result = block["content"]
    if result["type"] == "web_fetch_result":
        data = result["content"]["source"]["data"]
        fetched[block["tool_use_id"]] = (result["url"], len(data))
```

**Why it works.** The `web_fetch_tool_result` block arrives complete in its `content_block_start` event. Its `content` is a `web_fetch_result` holding the `url` and a `document` whose `source` has, for a text page, `"type": "text"`, `"media_type": "text/plain"` and the page in `data`. The key `tool_use_id`, for example `srvtoolu_xyz789`, repeats the `id` of the `server_tool_use` block that made the call. The inner type check skips failed fetches, whose content type is `web_fetch_tool_result_error`. For a PDF, `data` is base64-encoded.

**Wait through the gap.** No record appears right after the URL is streamed. The stream pauses while the content is retrieved, between the URL and the result. This is normal, and the reading loop should stay open.

**Why size is the thing to track.** Fetching itself costs nothing extra on the Claude API. The charge is the standard token price of the fetched content that becomes part of the conversation context, and web fetch calls are priced alike in regular Messages API requests and in the Message Batches API.